**Why not pruning can be the cheapest choice**

On short computer-use tasks with few screenshots, which never come near the token threshold for summarization, leaving all images in place costs the least. An image already in the prompt cache adds almost nothing per turn. Removing it invalidates the cache for all later content, and that loss is recovered only if the image would have been read on the order of ten more times, an estimate given by Anthropic's computer-use-best-practices README. The same README concludes that pruning earns its cost only when it actually heads off a server-side summarization.